A deploy that ships a new prompt template can break running conversations on Claude models with preserved thinking, such as Claude Fable 5.2. The Claude API compares the `system` text it receives with what earlier `thinking` signatures recorded, and a mismatch loses the reasoning (`drop_block`) or fails the request (`error`). A process restart or a client upgrade carries the same risk if the prompt is rebuilt each turn. The remedy is a frozen system prompt: produce it a single time at conversation start, persist the exact bytes alongside the transcript, and resend them unchanged from then on.